A dealership general manager hears a vendor promise that specialized AI will help his staff and his customers. His question is simple: does the vendor see those gains inside its own walls?

Rob Murphy, CMO of Impel, speaks to that point in Anthropic's customer story about the company. He sees Impel's internal work with Claude as a mirror of its own pitch to dealers. "Our entire business is about bringing highly specialized vertical AI solutions to dealers and OEMs," he said.

Murphy then named three results: "The things we've done with Anthropic's models and tools have delivered the same impact that we have with dealers: making the employee experience better, driving business results, and improving relationships with our customers." The comparison is Murphy's own assessment. The internal work includes a dealer roleplay agent for training reps, support triage agents, and Claude-drafted business review briefs.